To make a tool with tree-shaped input callable from Claude's scripts, its schema must contain no reference cycle, because the Claude API's programmatic tool calling (code execution tool `code_execution_20260120` or later) refuses a recursive `$ref`. Prose can carry the structure instead. One option swaps the self-referencing property for a plain object whose `description` states the shape:

```json
"subcategory": {
  "type": "object",
  "description": "A category with a name and an optional subcategory of the same form."
}
```

The other option spells out a fixed number of levels and describes further nesting at the innermost one, which is unrolling the recursion.